`trigger.value` is the input token count at which threshold compaction begins summarizing older context in the Claude Messages API. The feature is in beta, uses the header `compact-2026-01-12`, and is enabled through the `compact_20260112` edit. The value must be at least 50,000 tokens. If the edit has no `trigger` at all, compaction starts at 150,000 input tokens. This Python edit uses the minimum:

```python
{
    "type": "compact_20260112",
    "trigger": {"type": "input_tokens", "value": 50000},
}
```